**Q: A colleague told me Claude API webhooks only describe whole sessions, with nothing for the threads in them. Is that right?**

No, session threads have their own types. The Claude API's beta webhooks define three session thread event data types, one for each of created, idled and terminated:

- `BetaWebhookSessionThreadCreatedEventData`
- `BetaWebhookSessionThreadIdledEventData`
- `BetaWebhookSessionThreadTerminatedEventData`

Watch the `Thread` part of each name, because similar session-level types also exist in the beta. `BetaWebhookSessionThreadCreatedEventData` is distinct from `BetaWebhookSessionCreatedEventData`, and `BetaWebhookSessionThreadTerminatedEventData` is distinct from `BetaWebhookSessionStatusTerminatedEventData`. For thread-level handling, those three `SessionThread` types are the ones to cover.